**`io.modelcontextprotocol/subscriptionId` (MCP 2026-07-28)**

`io.modelcontextprotocol/subscriptionId` is the key that holds a subscription's ID in the Model Context Protocol (MCP) 2026-07-28 specification. It appears inside the `_meta` object of a notification's `params` and identifies the `subscriptions/listen` subscription that the message belongs to. In this prompt-list change notification, the ID is `listen-1`:

```json
{
  "jsonrpc": "2.0",
  "method": "notifications/prompts/list_changed",
  "params": {
    "_meta": {
      "io.modelcontextprotocol/subscriptionId": "listen-1"
    }
  }
}
```